**Q: Claude Code already bundles ripgrep, so I only need bubblewrap and socat to run it under the sandbox runtime on WSL2, correct?**

You need a third package. On Linux and WSL2, the sandbox runtime (`@anthropic-ai/sandbox-runtime`, a beta research preview) depends on `bubblewrap` and `socat`, the same pair the built-in Bash sandbox uses, and also on `ripgrep`. It's true that Claude Code bundles `ripgrep`, but the standalone runtime looks it up on your PATH, so install it with your distribution's package manager. Mac users can skip all three: on macOS the runtime uses the built-in Seatbelt sandbox and requires no extra packages.